Questions about how Anthropic handles privacy, which certifications it holds, what changed in its terms and policies, or how to report content or an intellectual property concern are grouped in one place. So are questions about Business Associate Agreements and the Data Processing Addendum. That place is the Claude Help Center (support.claude.com), in the 23-article collection named "Privacy and legal".